**Q: I found a Dynatrace MCP Server in the Claude marketplace. What does it actually do, and is it safe to build on?**

The Dynatrace MCP Server is listed as a plugin in the Claude marketplace, and it gives access to Dynatrace observability data: logs, metrics, problems and vulnerabilities. It reaches that data through DQL, the query language used by several of its tools, and through Dynatrace Intelligence. As for building on it, the listing carries a [DEPRECATED] label and a warning that reads "This package is deprecated and no longer maintained." The same warning sends users to two replacements, depending on the use case: Dynatrace-for-AI + dtctl for local development, and the Dynatrace Remote MCP Server for agent-to-agent work.